Review write tools, Review tool restrictions, and the Tools tab are the three places where an admin of a Claude Team or Enterprise organization can set the Microsoft 365 connector's limited write tools to Always allow after seeing a notice about them. The limited tools are 11 Outlook, Calendar, and Teams actions for which users can't choose Always allow by default. With more than one Microsoft 365 connector, the tool must be saved on each one. An Always allow that was saved before November 9, 2026 has to be saved again.